**Request to the web hosting team: a static site for public keys**

*From:* the operators of our self-hosted Claude Managed Agents server

*Background.* We are enabling agent identity: our server signs tokens that name each agent, and receivers (MCP servers and gateways) check them against public keys fetched from an issuer URL. The setup has six steps, in order: pick the issuer URL, create the signing key, publish the public keys, give the server the key, edit the settings file, and restart the server. We need you for the first and third.

*What we are asking for*

1. A hostname that we can keep. We propose `https://agents.example.com`, written exactly so: HTTPS, no path, no slash at the end.
2. Static hosting on it. Pointing the name at our Managed Agents server won't work, because that server doesn't serve the keys at the paths that receivers fetch.
3. Our `issuer-files` directory served at the root of that hostname, with the content type `application/json`.

*Where the files come from.* We run `./cma-server export-issuer -out issuer-files` with `CMA_AGENT_IDENTITY__ISSUER` set to the issuer URL and `CMA_AGENT_IDENTITY__KEY_FILE` set to the signing key's path. It writes the public keys under `issuer-files/.well-known/`. We will deliver the output to you. Rerunning key creation and publishing can overwrite our key and publish a different one, which makes receivers refuse our tokens.

*Later updates.* In a planned key change, we publish the new key first and sign with it only when all receivers have it. The old key remains published, through our `published_key_files` setting, until its tokens expire. If the key leaks, we will immediately send a set containing only a new key, and we need your cache cleared right away.